**`platform_telemetry_destination_auto_disabled`**

`platform_telemetry_destination_auto_disabled` is an activity in Anthropic's Compliance API feed (`GET /v1/compliance/activities`). It records that a telemetry destination, an endpoint registered to receive the organization's telemetry, was disabled automatically after deliveries to it failed. No telemetry is sent to that destination until an administrator enables it again. The `telemetry_destination_id` field identifies the destination with a tagged ID such as `"tdst_01HX..."`.